One team has an eval for its nightly Claude API job and wants to change the model on its interactive path. Another team has no eval and reads outputs by hand. Neither may apply the change yet. The first eval validates only the workload, or traffic class, that it covers, and hand review is enough only to gate free wins, the savings that leave quality intact. Model choice, like effort, budgets and multi-model architectures, is a tradeoff lever and needs an eval covering the affected class.